**One `404`, two theories. My colleague says we've got a bad tag key ID, and I say the whole feature is off for us. How do we settle it?**

One request decides it. Using the same Admin API key and the same headers as the failing call, list your organization's tag keys with the Claude Admin API for project tags (beta).

If that call returns `404` as well, you're right: the endpoints aren't available to the request. Look for a missing beta header, a key that belongs to a parent organization, or an organization without access.

If the list call works and only the request for one tag key or one project fails, your colleague is right. The API can't find that tag key or project, so check the ID. A project created moments ago is the exception, since it can return `404` for a short time.